**Resumable Messages works with and without streaming**

Resumable Messages, once enabled on a Claude API request, means that the request can pause. Streaming makes no difference to this: a streamed request and a non-streamed request can both pause. What changes is where the client reads the result. A non-streamed response reports the pause in fields such as `stop_details.resumption`, while a stream reports it in events such as `message_delta`. The feature is in beta, under the beta header `resumption-2026-10-08`.